Other AI companies should consider adopting sandboxing technology to improve the security posture of their own agents: that was the belief Anthropic expressed on October 8, 2025, when it introduced sandboxing features for Claude Code. The technology confines an agent within pre-defined boundaries. So that teams outside Anthropic could build safer agents more easily, the company released its sandboxing code as open source.